Claude Fable 5.2 stands apart in the current Claude lineup for its default effort. The effort parameter steers how much a model thinks under adaptive thinking, and on the Claude API it defaults to `high` for Claude Fable 5.2. The other three current models, Claude Opus 5.6, Claude Sonnet 5.6 and Claude Haiku 5.5, all default to `medium`. A Claude model that has no default effort value listed does not support the effort parameter at all.